Why resend an agent ID that a deployment already has? In Claude Managed Agents (beta), later edits to an agent do not flow into a scheduled deployment, which goes on running the one agent version it holds. If a deployment runs version 3 and the agent has since been updated, cron-triggered sessions still use version 3. The deployment picks up the latest version when it is updated with that same agent ID in the `agent` field (`Agent` in C# and Go).